**Exit code 1 from the self-test**

`drop_block_probe.py --self-test` exits 1 and prints `NOT WIRED` when its edited replay, a conversation resent with the first user message changed, returns without a dropped thinking block. On models with preserved thinking, such as Claude Fable 5.2, that edit should invalidate the block, so the absence of a drop means the Claude API's check is not running for that request. Stop there, because every measurement taken afterward would be meaningless. Record the responses of both replays in the report.